Scoring against the i2b2/n2c2 2010 assertion task requires its flat 6-class label, so three-axis output has to be converted. A finding whose experiencer is not `patient` becomes `associated_with_someone_else`; failing that, hypothetical temporality gives `hypothetical`; after that, presence decides among `absent`, `possible` and `present`.

```
if experiencer != patient        → associated_with_someone_else
elif temporality == hypothetical → hypothetical
elif presence == absent          → absent
elif presence == possible        → possible
else                             → present
```

This deterministic projection is defined for clinical-note-extract, a skill in Anthropic's anthropics/healthcare repository.